`batch.requestCounts().succeeded()` returns the number of requests that succeeded in a Claude Message Batches API batch. In the Anthropic Java SDK the call chain starts on a `MessageBatch` object, the type that `create(...)` and `retrieve(...)` under `client.messages().batches()` return. A natural place for it is right after the polling loop, when the batch's processing status has reached `ENDED`.

```java
System.out.println("Succeeded: " + batch.requestCounts().succeeded());
```